**One of our workspaces on Claude Platform on AWS uses a customer-managed encryption key. How do we make sure we keep a record when we accept Anthropic's BAA?**

Download the Business Associate Agreement (BAA) from the **HIPAA compliance** card in the Claude Console after you accept. Normally Anthropic emails a record of acceptance to the address entered during account setup, but if any workspace has a customer-managed encryption key, that email might not be sent.

You can also name a second recipient for the emailed record. Enter the extra address before accepting. Only one more is allowed, and it must be in the same domain as the account setup address. The option isn't available when the setup address uses a public email provider.